# Before and after: repairing one row of a Claude eval's results

A content classifier built on Claude is evaluated with the `/claude-api build-eval` layout. Its `.claude/hillclimb/<flow>/_state.json` declares three metric ids under `metrics`: `precision`, `recall` and `specificity`. The runner writes one JSON object per case to `results.jsonl`. Only the scoring and performance fields are shown, with illustrative values.

Before:

```json
{"grade": true,
 "latency": 2.1,
 "num_tools": 0,
 "tokens": {"in": 840, "out": 35}}
```

After:

```json
{"grade": {"precision": 1.0, "recall": 1.0, "specificity": 0.0},
 "explanation": {"specificity": "Flagged a harmless quotation."},
 "latency_s": 2.1,
 "tool_calls": 0,
 "web_searches": 0,
 "usage": {"input_tokens": 840, "output_tokens": 35,
           "cache_read_input_tokens": 0,
           "cache_creation_input_tokens": 0}}
```

**The grade became a dict.** A bool or a number is a valid `grade` in general, but not once several metrics are declared. The report adapter finds per-case scores in `grade` only, so the original `true` left a dash in all three metric columns. Declaring the ids gives the report its columns; each row must then populate every declared id.

**The judge's text gained a home.** `explanation` is optional, maps metric ids to strings, and sits next to `grade` rather than inside it. It is meant for judge rubric text.

**The performance keys were renamed.** The full viewer's default perf columns look for `latency_s`, `tool_calls`, `web_searches` and `usage` by exact name, and `usage` holds `input_tokens`, `output_tokens`, `cache_read_input_tokens` and `cache_creation_input_tokens`. Near-matches such as `latency` or `num_tools` are not read.